"Build an async tool loop" is Anthropic's tutorial for writing a loop around async tools, the Claude Platform feature for running a slow tool in the background. Its program calls the Messages API directly, since the SDK's tool runner doesn't support async tools. The loop covers four jobs: it runs a slow tool in the background, answers wait calls (Claude's calls to the `wait` tool), sends late results, and ends the calls that it stops.